**Q: My manager asked for concrete use cases before approving work on Claude's Slack automation. What should I list?**

The Claude Tag API (beta, Claude Enterprise organizations only) manages Claude Tag, which is Claude answering mentions in Slack threads. Five situations call for it:

- You want Claude turned on only in channels you've approved.
- A script should give a channel its tools.
- You must audit Claude Tag settings.
- Your team keeps configuration in version control and wants Claude Tag's there too.
- You want to manage Claude Tag with Terraform.

The last two are configuration-as-code workflows. Mention one limit in your write-up as well: some tasks stay in claude.ai, such as connecting a Slack workspace.